# Loud Versus Silent: Two Kinds of Sensitive Email

The Gmail inbox traps guide in Anthropic's Small Business plugin treats two kinds of risky email in opposite ways, and it describes both treatments as deliberate. One is mail that carries authentication material, such as a one-time password (OTP). The other is a payment-detail change email, the wire-fraud case that the plugin handles separately in `inbox-manager`.

| | Authentication mail | Payment-detail change email |
|---|---|---|
| Risk | Account takeover if a code reaches a shared channel | Wire fraud |
| Who should see it | Nobody but the owner | The owner must see it |
| Treatment | Silent: classed as handled and counted | Loud: surfaced, undrafted, not suppressed |

**The silent case.** Authentication material never leaves the inbox under the guide's rule. The category takes in one-time passwords, verification and security codes, password-reset links, magic sign-in links, API keys and tokens, and multi-factor prompts. The danger comes from ordinary summarizing: a digest, morning brief or triage summary quotes subjects and snippets, and in doing so could move a code into a chat transcript, a saved file or a Slack channel. A skill therefore quotes neither subject nor snippet, leaves the body out, and does not follow or reproduce the link. If the mail has to be named at all, only its category appears, as in the guide's example:

```
Handled (14) — 6 newsletters, 5 platform notices, 3 sign-in and security codes
```

**The loud case.** Hiding a payment-detail change email would keep a fraudulent wire request from the person who has to see it. The skill brings the message prominently to the owner's attention and leaves it undrafted.